**Q: Module path and minimum toolchain for compiling `ant` myself?**

Installing Claude's `ant` CLI from source requires Go 1.26.11 or later. The path includes a `v2` segment:

```bash
go install github.com/anthropics/anthropic-cli/v2/cmd/ant@latest
```

`go install` writes the binary to `$(go env GOPATH)/bin`. If that directory isn't on your `PATH` yet, add it:

```bash
export PATH="$PATH:$(go env GOPATH)/bin"
```

With an older Go version, you can skip the build and use the curl install script (macOS, Linux, WSL) or Homebrew (macOS). Once `ant` is available, `ant auth login` signs you in to the Claude API.